A wedding photographer moving into corporate events deletes cold emails that are plainly the same text with her studio's name dropped in. She does not want to send that kind of message to her own prospects.

The grow-pipeline skill in Anthropic's small-business plugin says that merging a company name into a template is not personalization. Its test is short: "If the message could go to anyone with two words changed, it is not ready."

The writing step, handled by the `outreach-composer` skill, starts from the ranked prospects and the reason attached to each, plus a voice profile of the owner. If no profile exists, one is built from 15 to 30 of the owner's own sent messages first. The first message stays under 120 words, and every touch in the sequence carries a fresh reason to exist.